**So once Claude has the list of DocuSign envelopes waiting on signatures, it still needs a second call with the envelope's ID before it can read the actual contract, correct? I'm asking about the contract-review skill in the Small Business plugin.**

Correct. The contract-review skill in Anthropic's Small Business plugin (anthropics/knowledge-work-plugins) directs Claude to call the DocuSign MCP tool `getEnvelope` with the `envelopeId` to get the full envelope details, and then to download the document for reading. The two tool names differ by one letter. The plural `getEnvelopes` lists envelopes and returns each one's `envelopeId`, while the singular `getEnvelope` takes that ID and retrieves one specific envelope.